A dental-supply wholesaler's order assistant paces its own traffic from the limits listed for its workspace. One model's group isn't in the list, so the code defaults to zero and refuses to send anything.

By default, the workspace list endpoint of Claude Platform's Rate Limits API returns only overrides, meaning values stored on the workspace itself. A missing rate limit group has no override and inherits the organization-level limit. Passing `include_inherited=true` shows those inherited values, and the organization endpoint shows them as well. In Python, with an Admin API key and an example workspace ID:

```python
client = anthropic.Anthropic()

for entry in client.organization.workspaces.rate_limits.list(
    "wrkspc_01JwQvzr7rXLA5AGx3HKfFUJ",
    include_inherited=True,
):
    for limit in entry.limits:
        print(f"{limit.type}: {limit.value} ({limit.source.type})")
```

A `source.type` of `organization` marks an inherited value, and `workspace` marks a stored override.